Adding or removing a keyword or negative keyword, or setting a budget, bid or bidding strategy, can be done from Claude for Google Ads and Microsoft Ads accounts. Yahoo! JAPAN Ads is the third platform, and it is included on the reporting side alongside the other two. The Claude marketplace plugin that offers this combination is Windsor.ai for Search Ads, made by Windsor.ai.